**Q: Is there a way to show a loading placeholder in an MCP app widget before the tool's result shows up, and to remove it if things get aborted?**

Two handlers on the `@modelcontextprotocol/ext-apps` `App` class cover this. The first, `app.ontoolinputpartial = ({ arguments }) => {...}`, fires while Claude is still streaming the tool's arguments. You can use it to display a skeleton, meaning a placeholder view, before the result lands; the `build-mcp-app` skill in Anthropic's `mcp-server-dev` plugin suggests text such as "Preparing: <title>…". The second, `app.ontoolcancelled = () => {...}`, fires if the call is aborted, and that handler is where you clear the skeleton.